The wish list for a solar installer's quoting agent has several items: search for local information, pull in specific web pages, run sizing calculations, and connect to the company's MCP server. Before estimating the work, the developer compares it with what Claude Models on Google Cloud (Google managed) supports.

Searching is covered, since the web search tool is supported, as are the bash, browser use, computer use, memory, and text editor tools. The other items map to features on the unsupported list:

* **Server-side tools:** code execution, web fetch, and advisor
* **Agent infrastructure:** Agent Skills, MCP connector, and programmatic tool calling
* **Claude Managed Agents**

The estimate therefore can't assume web fetch for pages, code execution for the calculations, or the MCP connector for the company server. Claude Managed Agents isn't available for running the agent on this offering either.